Looking through scored output, a librarian building a catalog of expeditions asks a practical question. If the extractor writes that a person "was commander of" a mission while the answer key says "commanded", does it lose the point?

In the knowledge graph evaluation in Anthropic's claude-cookbooks repository, it does not. A relation links two entities, a source and a target, through a predicate, the wording that describes the link. The relation counts as a true positive if both canonicalized endpoints match a gold (source, target) pair from the hand-labeled answers. Canonicalized means lowercased, with known variants mapped via `data/alias_map.json`.

Predicate wording is ignored, so "commanded" and "was commander of" both count. The same rule has a cost: a semantically wrong predicate such as "destroyed" between the same two entities would also be scored as correct.